Prompts and responses from Cowork or Claude Code can show up in OpenTelemetry logging, which streams per-event telemetry to your own collector, so a team already running that collector might treat it as its record of session content. Anthropic recommends a different route for that content. To read what happened in those sessions, a Claude Enterprise organization should retrieve the retained transcripts with a Compliance Access Key through the Compliance API.